**Resumable Messages limits on Amazon Bedrock**

Resumable Messages, the beta feature that lets Claude continue a paused turn in a later request, has two restrictions on Amazon Bedrock. First, it is not available in AWS GovCloud, and that holds for both Amazon Bedrock and Amazon Bedrock (bedrock-runtime). Second, on bedrock-runtime it works only through InvokeModel. Requests made through Converse can't use it.